**Once our EFS stack is deleted, do the deny rules on the S3 bucket stop applying?**

They keep applying, because the bucket policy outlives the stack. In the Enterprise Frontier Safeguards (EFS) CloudFormation template for a customer-held Amazon S3 bucket, the policy resource is declared like this:

```yaml
RetentionBucketPolicy:
  Type: AWS::S3::BucketPolicy
  DeletionPolicy: RetainExceptOnCreate
  UpdateReplacePolicy: Retain
```

Deleting the stack is how you end Anthropic's access, after reading "Stop using your bucket" in Anthropic's documentation. The bucket, its policy, its lifecycle rules and its KMS key all stay, and retained data stays until you delete it. Statements such as `RequireTls` and `NobodyHardDeletesSlabVersions` (which refuses permanent version deletes under `slab/` and `safeguards-data/slab/`) remain in force. Remove that second statement before you try to empty the bucket.